A migration baseline for preserved thinking on the Claude API is one proportion: of the conversations in the test slice (the captured traffic being replayed), the share that have a first break. A first break is the earliest turn where a replayed `thinking` block stops matching the conversation before it. If 6 of 30 replayed conversations have one, the baseline is 20%. The unit is conversations, not requests.